Third-party advertising is called a recurring trap in Privacy Impact Assessment work by Anthropic's claude-for-legal privacy-legal plugin, which has Claude research whether such advertising lands in a regulated category under whichever regime applies. The broader task is to test each data flow against current statutory definitions of a "sale," a "share," or another regulated disclosure, under disclosure-regulating laws like CCPA/CPRA and other US state privacy statutes. These directions are found in the plugin's pia-generation skill.